A hospitality group's procurement officer wants to see what the company is billed for Claude. Her department head agrees, yet wants her access limited to looking at billing, with analytics left closed. He asks the administrator whether access can be split that finely or comes as a single bundle.

It can be split. On a Claude Enterprise plan, a custom role has an Admin permissions tab where access is set separately for each administrative area. The screenshot in Anthropic's changelog entry "Grant admin permissions without making someone an Owner" shows exactly this combination: Billing is set to "Can view" and Analytics is set to "No access".

The administrator goes to Organization settings > Roles, opens the custom role, selects its Admin permissions tab, and sets Billing to "Can view" and Analytics to "No access". The procurement officer is not made an Owner.